Rate Limits API calls fit at two points in the life of a gateway or proxy that sits in front of the Claude API: once at startup, and again on a recurring schedule. The API is part of the Claude Admin API and returns the rate limits currently configured for an organization and its workspaces. Anthropic can adjust those limits, so numbers hardcoded into the gateway drift away from the real ones. A startup read loads the current values, and the scheduled reads pick up any later adjustment. Calls require Admin API credentials.